While writing an attendance script, a backend engineer notices that some of her meeting identifiers contain slashes, and she wonders how to place them in a URL path. The Zoom plugin's usage-reporting guide, in Anthropic's knowledge-work-plugins repository, covers this case. The participant report comes from `GET https://api.zoom.us/v2/report/meetings/{meetingId}/participants`, and `meetingId` may be either the meeting ID or the meeting's UUID. When a UUID contains `/` or `//`, it must be double-encoded, which means running URL encoding on it twice:

```javascript
const encodedId = meetingId.includes('/') 
  ? encodeURIComponent(encodeURIComponent(meetingId))
  : meetingId;
```

An identifier with no slash passes through unchanged. The guide's example then puts `encodedId` in the path, requests `page_size: 300`, and reads the attendees from `response.data.participants`.